Planning a roadmap for a city's permit-application agent, an engineer expects heavy traffic on the Claude API and wants to know which tool-context measures to build now and which can wait. A reasonable sequence on Claude Platform has four stages:

1. From the start, enable prompt caching on the tool definitions. Cache writes cost 25 percent more than base input pricing, and this pays back on the second request that hits the cache.
2. At 10 or more tools, or when baseline context usage becomes noticeable, add tool search so that definitions load on demand.
3. Once single conversations run long enough that early results stop mattering, add context editing to remove old `tool_result` blocks.
4. If repetitive chains of small tool calls appear that could run as one batch, consider programmatic tool calling.

With six tools and short chats today, the permit agent begins at stage one.